**Route for disabling an API key?**

Method and path, please. And what identifies the key in the request?

For the Claude API's beta Disable API Key endpoint, send a POST to this path:

```
POST /v1/organizations/api_keys/{api_key_id}/disable
```

The single path parameter, `api_key_id`, is a string containing the ID of the API key you want to turn off. That is the key's object ID, the same value that appears as `id` on the `BetaAPIKey` object describing the key, for example `apikey_01BcDeFgHjKmNpQrStUvWxYz`. With that ID, the path would read `/v1/organizations/api_keys/apikey_01BcDeFgHjKmNpQrStUvWxYz/disable`. The key then stays off until it is enabled again.